**Moving a report generator into a CMEK organization**

A developer has a warehouse tool that turns shift notes into JSON stock reports with Claude Fable 5.2. The company's account is a CMEK organization, and the developer plans to reuse request code from another project, where the request itself pins the reply and the tool arguments to schemas.

That code relies on structured outputs, the Claude API's two schema features: JSON outputs (`output_config.format`) and strict tool use (`strict: true`). In a CMEK organization, neither one is available for Claude Fable or Claude Mythos models.

The warehouse tool's requests therefore omit `output_config.format`, and its tool definitions omit `strict`. Checking moves into the application: the code validates each report and each tool input against the expected schema before updating stock counts. The same approach applies if the team switches to a Claude Mythos model inside that organization.